**Merging before you write a Claude Tag Bundle's plugin list**

Between two of your requests, someone might edit a Bundle's plugins in claude.ai, even under read-only mode. Someone might also connect a credential, which for certain services makes claude.ai add Anthropic's plugin for the service. A saved copy misses those additions, and sending it drops them, sometimes with no way to restore them through the API. Read the live list, merge the new plugins into yours, and only then call Update Bundle Plugins, the Claude Tag API request (beta, Claude Enterprise only) that removes whatever the sent list leaves out.